While writing a recipe-planning server for the Model Context Protocol (MCP), Jonas wonders whether each form field now needs a starting value. He has a sensible guess for the number of servings but none for the name of the dish, and he has begun inventing placeholder text to fill the gap.

He can stop. In MCP elicitation, where a tool asks the user for information on demand, the `default` field is optional. SEP-1034 (created 2025-07-22, status Final) considered making defaults required and rejected that, since it would break existing implementations. Jonas sets a value only where it helps:

```typescript
properties: {
  servings: { type: "integer", title: "Servings", default: 4 },
  dish: { type: "string", title: "Dish" }
}
```

The `dish` field, with no `default`, remains valid. Because SEP-1034 is preserved as a historical record, the current MCP specification governs requirements after finalization.